**Thinking blocks outside the handover turn**

Thinking blocks hold a Claude model's reasoning in the conversation history. When they sit in a turn that has no `fallback` block (the marker of a switch between models after a refusal), the Claude SDKs' client-side refusal fallback middleware (beta) doesn't edit or remove them. They travel with the request unchanged. The Claude API then drops those that the fallback model can't read.